The output of `spire-agent api fetch jwt` is more than a token, and a developer on a sports match-recap generator has been selecting the long string with a mouse each time he checks his Claude API federation setup.

For Workload Identity Federation with SPIFFE, the bare JWT-SVID (the signed workload identity token) can be extracted in a pipe. Adding `-output json` yields a two-element JSON array holding the SVID response and the bundle response, and `jq` picks the token out of the first element:

```bash
spire-agent api fetch jwt \
  -audience https://api.anthropic.com \
  -socketPath /run/spire/sockets/agent.sock \
  -output json \
 | jq -r '.[0].svids[0].svid'
```

If his SPIRE version lacks the `-output` flag, the command prints a labeled block, and `awk` isolates the token line from that default output:

```bash
spire-agent api fetch jwt \
  -audience https://api.anthropic.com \
  -socketPath /run/spire/sockets/agent.sock \
 | awk '/^[[:space:]]*eyJ/{print $1; exit}'
```

Either result is ready to decode and compare against the federation rule.